Either-attempt scoring is a form of auto-retry in which an eval case is marked as passed as long as one of its attempts passes. In a cost-reduction search on a Claude-powered app, any such scoring is turned off before results from an arm (a configuration under test) are trusted. Disabling it sits among the wiring checks, next to recording the model id from the response and confirming per-case usage fields.